# Worked Example: Configuring the Linux Transcription Bot

The Zoom plugin in the GitHub repository anthropics/knowledge-work-plugins is partner-built and includes a guide to building a transcription bot with the Zoom Meeting SDK for Linux. That bot takes its settings from environment variables kept in a `.env` file, grouped by purpose:

```bash
# Zoom SDK Credentials
ZOOM_CLIENT_ID=your_client_id
ZOOM_CLIENT_SECRET=your_client_secret

# Meeting Info
ZOOM_MEETING_NUMBER=1234567890
ZOOM_MEETING_PASSWORD=abc123

# Transcription Service
ASSEMBLYAI_API_KEY=your_api_key

# Bot Config
BOT_NAME="Transcription Bot"
BOT_JOIN_RETRY_ATTEMPTS=5
BOT_JOIN_RETRY_INTERVAL_MS=60000
```

The guide's C++ `loadConfig()` function fills a `BotConfig` struct. Each field is read with `getenv()`, and the `?:` operator supplies a fallback when the variable is missing:

```cpp
cfg.meeting_number = std::stoull(getenv("ZOOM_MEETING_NUMBER") ?: "0");
cfg.bot_name = getenv("BOT_NAME") ?: "Transcription Bot";
cfg.join_retry_attempts = atoi(getenv("BOT_JOIN_RETRY_ATTEMPTS") ?: "5");
cfg.join_retry_interval_ms = atoi(getenv("BOT_JOIN_RETRY_INTERVAL_MS") ?: "60000");
```

The meeting number is a `uint64_t` converted with `std::stoull`, while the two retry settings are `int` values converted with `atoi`.

Suppose a developer sets the credentials and meeting details but leaves all three `BOT_` variables unset. The struct then holds the name "Transcription Bot", 5 join attempts and an interval of 60000 ms between them.

Those retry settings exist because of how the bot gets into external meetings. The guide says to join external meetings with an OBF token, and OBF tokens require the owner to be present. Since that condition may not hold at the first attempt, the guide tells developers to implement retry logic for the meeting join.